Marisol runs a small translation agency and uses Claude most working days. One morning Claude asks her to prove who she is, and she wonders why an AI product would care about that at all.

What she is seeing is identity verification on Claude, the process Anthropic uses to confirm who is using the product. Anthropic gives three reasons for it: preventing abuse, enforcing its usage policies, and complying with legal obligations. The thinking behind it is that handling powerful technology responsibly begins with knowing who has access to it.

Marisol completes the check by presenting a valid government-issued photo ID, the physical document, and she may be asked to take a live selfie with her phone. Anthropic uses what she submits only to confirm who she is and to meet its legal and safety obligations.